Every Friday, a director of engineering at a travel startup messages the backend team to ask how many security issues are still open. He has no plans to patch code or change statuses, and he only wants to follow along. Claude Security, a beta feature in Claude.ai for Claude Enterprise accounts, has a role for this: View, meant for members who just need to stay informed about a Project, the group of repositories that Claude scans. Someone with the Full role, which manages access, opens the Project, clicks Share, and gives the director View. Updating a finding's status and starting fixes come with the Triage role, so View is the closer match for him. He needs a seat that includes Claude Code.